**Write tool in Claude Code**

Write is the built-in Claude Code tool that creates a new file or overwrites an existing one with the full content provided. It supplies the whole file, whereas the Edit tool makes targeted edits to specific files. File encoding can stop it: Write refuses to overwrite some non-UTF-8 files, such as Shift-JIS text.